Grouping Claude models by family in Terraform should not rely on reading the model's `id`. Claude Opus 4.5 and Claude Opus 4.6, for example, both report `opus` in a dedicated attribute, `line`, which the Anthropic Terraform provider exposes on items of the `anthropic_models` data source. Besides "opus", it can hold "haiku", "sonnet", "fable" or "mythos", a set that may grow with further lines. A `null` there marks a model that is part of no line.

```hcl
data "anthropic_models" "families" {}

output "line_by_id" {
  value = { for m in data.anthropic_models.families.items : m.id => m.line }
}
```